An application can be turned down with no specific reason given, and the evaluation criteria can be modified on the same terms, because Anthropic has reserved both rights for itself. Whether a venture capital firm is eligible is a decision left to Anthropic's sole discretion. These conditions apply to any firm seeking to join the Anthropic VC Partner Program.